**Need a working curl command to cap one user's spend on Claude Enterprise.**

Use the Claude Enterprise Admin API, which is in public beta for Enterprise organizations with usage credits enabled. This request sets a per-user spend limit, an override that applies to a single member:

```bash
curl -X POST "https://api.anthropic.com/v1/organizations/spend_limits" \
  -H "x-api-key: $ANTHROPIC_ADMIN_KEY" \
  -H "content-type: application/json" \
  -d '{"scope": {"type": "user", "user_id": "user_01AbCdEfGh"}, "amount": "75000"}'
```

Replace `user_01AbCdEfGh` with the member's ID and `"75000"` with your limit, written as a string in minor units. The key in `x-api-key` must carry the `write:spend_limits` scope. Because `period` is omitted here, the limit uses the default, `"monthly"`.